**Q: I'd like to use a plain key for Claude Code with Microsoft Foundry, but I can't find it. Where is it, and what do I do with it on Windows versus my Mac?**

The key is in the Microsoft Foundry portal. Go to your resource, open the **Endpoints and keys** section, and copy **API Key**. Claude Code reads it from the `ANTHROPIC_FOUNDRY_API_KEY` environment variable, so replace `your-azure-api-key` below with the value you copied.

Bash or Zsh:

```bash
export ANTHROPIC_FOUNDRY_API_KEY=your-azure-api-key
```

PowerShell:

```powershell
$env:ANTHROPIC_FOUNDRY_API_KEY = "your-azure-api-key"
```

The syntax depends on your shell. Watch for a leftover `ANTHROPIC_FOUNDRY_AUTH_TOKEN`, since that bearer token variable takes precedence over the API key.